Claude's Message Batches API is compatible with prompt caching, with one limit: cache hits are provided on a best-effort basis. A cache hit is a request reading a prefix that was already written to the cache. Batch requests are asynchronous, can be processed concurrently, and can be processed in any order, so a shared prefix across the requests in a batch does not guarantee that each one hits.